**Q: For our company-wide intro to Claude Cowork, I planned a tour of the interface, then file access, then Q&A. Would you change anything?**

Restructure it around one real task. Anthropic's format for this session is the All-Staff 101: a 30–60 minute workshop in which every attendee completes a real delegation-style task in Claude Cowork before the session ends. The task should produce a deliverable, such as a document or formatted report, and not just a chat response.

The interface and file access still get covered, but in the context of completing that task and not as standalone steps. For example, attendees learn to select the folders Claude Cowork can read from and write to at the moment their task needs those files, then find the finished work delivered back there.